**Q: We run QuickBooks Online, and a sister company runs Bexio. Which Breezing connector tools in Claude deal with those two platforms?**

The connector for Breezing, crypto accounting software that books journals to accounting platforms, names these tools by prefix. Its QuickBooks Online tools start with `qbo_` and include:

- `qbo_sync`
- `qbo_accounts_create`
- `qbo_accounts_refresh`
- `qbo_classes_refresh`
- `qbo_entities_refresh`

Its Bexio tools start with `bexio_` and include:

- `bexio_sync`
- `bexio_accounts_refresh`

Both platforms have a sync tool and an accounts refresh tool. According to Breezing's Claude marketplace listing, Claude can trigger the sync to your accounting platform, and tools that change data are flagged so that Claude asks you to confirm before it writes.